No code change is needed in an integration that takes IDs from a chat message's `generated_files` array and passes them to the file endpoints. Every ID in that array is accepted, as reported on December 28, 2026. Earlier failures came from a bug that lasted until December 11, 2026: IDs beginning with `claude_file_` were refused with a 400 `Invalid claude_gen_file_id format` error, which could leave an export short of files. The endpoints involved were the Compliance API's generated-file download and metadata endpoints.